A team that keeps its plugins in GitLab, whether on gitlab.com or on an instance it manages itself, can use that repository as the origin of an organization plugin marketplace on a Claude Team or Enterprise plan. The same team can't yet point Claude Code cloud sessions at a GitLab repository. The capability that makes the first case work is the GitLab-synced marketplace, a beta feature that covers plugin marketplace sync and nothing else.